A forward-only integration with the Compliance API Activity Feed asks only for newer activities, either from a saved cursor or from an advancing `created_at.gte` value. It misses any Security posture activity (`org_security_control_attestation_updated`) that becomes queryable late. These activities can appear after the feed's usual 1-minute indexing lag with a `created_at` already in the past, behind the point the integration has reached. Reading the whole feed with no `activity_types[]` filter does not close this gap.